**Q: My understanding is that `stream_turn` in commerce-agents turns every failure into an `error` event, so I don't need a try/except. Correct?**

Not quite. In the `shopping_agent_runtime` package of anthropics/commerce-agents, three cases end with an `error` event carrying a plain notice: a turn the model declines, a turn past the context window, and a turn that showed nothing. The runtime emits those events itself.

An API error or a stream error behaves differently. It propagates out of `ShoppingAgent.stream_turn`, and the host application is responsible for catching it and emitting an `error` event. Your host therefore does need to catch exceptions around the turn. The example hosts handle this in `examples/demo_common/host.py`.